**Q: What does the Anthropic Rust SDK give me for managing my organization's plugins? Just the method surface, please.**

The beta resource `client.beta().organization().plugins()` has five methods. The return types below are what you get by awaiting each call.

- `create(PluginCreateParams)` sends `POST /v1/organizations/plugins` and returns `BetaPlugin`.
- `retrieve(PluginRetrieveParams)` sends `GET /v1/organizations/plugins/{plugin_id}` and returns `BetaPlugin`.
- `update(PluginUpdateParams)` sends `POST /v1/organizations/plugins/{plugin_id}` and returns `BetaPlugin`.
- `list(PluginListParams)` sends `GET /v1/organizations/plugins` and returns `Page<BetaPlugin>`.
- `delete(PluginDeleteParams)` sends `DELETE /v1/organizations/plugins/{plugin_id}` and returns `BetaDeletedPlugin`.

Updates use `POST` to the plugin's own path. Don't confuse this resource with `client.beta().organization().analytics().plugins()`, whose `list` method returns `Page<BetaAnalyticsPluginActivity>`.